A ski resort operator's developer has approval from Anthropic, obtained through the vendor of its Claude-based analytics tool, and ten free minutes. He plans to finish quickly and fix mistakes afterward.

Turning on Enterprise Frontier Safeguards (EFS, in beta) includes choices a company can't undo itself, such as linking another organization, selecting **Customer use** or accepting the terms. He should first read what getting access changes. Then he opens **Enterprise Frontier Safeguards** under **Programs** in the Verification Portal (portal.anthropic.com) and clicks the setup button, such as **Finish setup**. He answers whether each organization is for internal use or customer use, confirms the program requirements and accepts the terms. On Claude Platform, accepting them gives access only to organizations that don't process protected health information. The vendor, if it supports EFS, then connects the bucket and key and turns EFS on in its product.